`user.message` is the event to send last when repairing a Claude Managed Agents session that emitted `session.error` and went `idle` over an invalid `web_search` or `web_fetch` setting. Before it, a session tools update (a change to the `tools` of that existing session) replaces the bad setting. The agent needs the same correction in a separate update. Without that update, sessions created later do not receive the fix.